**I keep seeing "portfolio transition" in descriptions of the 55ip connector for Claude. Am I right that it just means moving a client's current investments into a different strategy?**

Yes, that is the meaning. In the J.P. Morgan Asset Management (55ip) connector for Claude, a portfolio transition is the move of a client's existing holdings into a new or recommended investment strategy. The connector's job is to evaluate the potential tax implications of that move. An advisor who has recommended a strategy to a client can use it to explore what the shift from the current holdings to the recommended ones could mean for taxes. The implications are described as potential, since the connector examines a proposed transition. It is available to existing 55ip clients only.